Checking a newly set up Slack channel, a helpdesk technician finds no stored value for how Claude takes part in it. He has two questions: what Claude follows in the meantime, and whether he could undo a choice once it is stored.

He is looking at `settings.reply_mode`, read through the `anthropic_beta_claude_tag_slack_channel` data source in the Anthropic Terraform provider (public beta). On a Claude Tag channel, a null `reply_mode` means the channel stores none yet. Claude then follows the reply mode chosen in Slack, if one was chosen. Otherwise it follows `automatic`.

Storing a mode is a one-way step in one respect. A stored reply mode can be changed, for instance from `mention_only` to `thread`, but it can never be cleared. Once the channel stores a mode, the technician cannot return it to null.